`getTracer('my-service')` is the first step in the PHP pattern for tracing an Anthropic SDK call under an application's OpenTelemetry span. It is called on `Globals::tracerProvider()`, where `Globals` is `OpenTelemetry\API\Globals`. The tracer builds and starts a span, `activate()` makes it the active span and returns a scope, the SDK call runs in `try`, and `finally` detaches the scope and ends the span.

```php
use OpenTelemetry\API\Globals;

$span = Globals::tracerProvider()->getTracer('my-service')
    ->spanBuilder('summarize_issues')->startSpan();
$scope = $span->activate();

try {
    // Anthropic SDK call
} finally {
    $scope->detach();
    $span->end();
}
```